Keeping video tiles in the right order in a Zoom Meeting SDK app means reacting to three kinds of change: the host rearranges the videos, the user alters a personal arrangement, or the setting for following the host switches on or off. These map to `onHostVideoOrderUpdated(IList<unsigned int>* orderList)`, `onLocalVideoOrderUpdated(IList<unsigned int>* localOrderList)` and `onFollowHostVideoOrderChanged(bool bFollow)`. The Zoom plugin's example overrides all three in a class derived from `IMeetingVideoCtrlEvent`.

```cpp
void onFollowHostVideoOrderChanged(bool bFollow) override {
    if (bFollow) {
        // Now following host's order
    } else {
        // Using local order
    }
}
```